A paralegal has revised a long contract in Word and wants Claude to look at how the pages are laid out, which plain extracted text does not show. The example DOCX skill in Anthropic's article "How to create Skills: Key steps, limitations, and examples" (November 19, 2025) covers this case. A skill is a set of custom instructions in a SKILL.md file, and this one tells Claude to analyze Word documents visually by converting them to images in two steps:

```bash
soffice --headless --convert-to pdf document.docx
pdftoppm -jpeg -r 150 document.pdf page
```

The first command turns the DOCX file into a PDF. The second takes that PDF and writes its pages as JPEG images, with names like `page-1.jpg` and `page-2.jpg`. The order is fixed because `pdftoppm` works on the PDF that the first step produces.